**Permission inventory for a model evaluation harness**

An evaluation harness running on Claude Platform on AWS looks up the available models, counts the tokens in its prompts, runs a few prompts directly, and then submits the full test set through the Message Batches routes. Access on this platform is controlled by AWS IAM, and each API route needs an action in the `aws-external-anthropic` namespace. The inventory below follows the harness step by step.

| Step | Route | IAM action |
| --- | --- | --- |
| See which models exist | `GET /v1/models` | `ListModels` |
| Inspect one model | `GET /v1/models/{id}` | `GetModel` |
| Count prompt tokens | `POST /v1/messages/count_tokens` | `CountTokens` |
| Run a trial prompt | `POST /v1/messages` | `CreateInference` |
| Submit the test set | `POST /v1/messages/batches` | `CreateBatchInference` |
| Find earlier runs | `GET /v1/messages/batches` | `ListBatchInferences` |
| Check a batch | `GET /v1/messages/batches/{id}` | `GetBatchInference` |
| Fetch the outputs | `GET /v1/messages/batches/{id}/results` | `GetBatchInference` |
| Abort a bad run | `POST /v1/messages/batches/{id}/cancel` | `CancelBatchInference` |
| Remove an old run | `DELETE /v1/messages/batches/{id}` | `DeleteBatchInference` |

Two rows deserve attention. Token counting sits under the `/v1/messages` path, yet `CreateInference` does not authorize it, so `CountTokens` has to be granted on its own. Checking a batch and fetching its outputs share one action, which means a dashboard that holds `GetBatchInference` only to display batch metadata can download the results too.

CloudTrail classifies each action as either a Data event (high-volume, data-plane operations) or a Management event (control-plane operations). Everything in this inventory is a Data event. If the harness authenticates with an API key instead of AWS SigV4, its principal also needs `CallWithBearerToken`, which maps to no route.